A synthetic biologist has brainstormed, weeded out weak ideas and read the literature. One idea survives, but it is still a loose paragraph, and he has no answer when a labmate asks what happens if it fails.

Phase 5 of the Intuition Pumps workflow, Idea Refinement and Output, in the scientific-problem-selection skill of Anthropic's Bio-Research plugin, tells Claude to help with four steps. First, crystallize the idea: the biological question, the technical approach and what is novel. Second, articulate fixed versus floating parameters, meaning what must remain constant and what can flex if obstacles arise. Third, identify key assumptions, separating those about biology from those about technology capabilities. Fourth, sketch alternative paths: a Plan B if the primary approach fails, and whether the project can be designed to succeed regardless of outcome.